An administrator of Claude Desktop on third-party (3P) has no configuration key, not even `otlpContentCapture`, for switching off or trimming the per-session log of prompts, responses, and tool activity that on-device Claude tab sessions produce. The app never transfers this log off the device, but it also leaves it unencrypted, so full-disk encryption on the device is what protects it at rest. The log in question is the session audit log, `audit.jsonl`.